**Why a model block in personal settings does nothing**

A developer who writes a list of models to block into `~/.claude/settings.json`, `.claude/settings.json` or `.claude/settings.local.json`, or who hands it to Claude Code with `--settings`, gets a warning and no block. Claude Code honors `deniedModels` only from managed settings that the organization deploys, and only on v2.1.283 or newer. There the value is an array of model aliases or IDs. Until someone sets it, the key stays unset and blocks nothing.